**"Configure SSO" and "Set up directory sync" in Claude**

"Configure SSO" is the option an admin selects after opening a newly added identity provider in a Claude parent organization. It leads to the setup portal, where the admin connects a SAML or OIDC application for single sign-on. "Set up directory sync" is the companion option, needed only if the organization uses directory sync, and SCIM is connected in the setup portal as well. These steps are part of multiple identity providers, in beta for parent organizations enrolled in centralized management on Enterprise plans and Claude Platform.